**Zocks only pulls data out of our systems, right? We'd still have to enter the updates ourselves?**

No, the connection runs in both directions. Zocks, the AI assistant for financial advisors, reads from the tools a firm already runs and also writes back to them. Its Claude Marketplace listing describes keeping CRMs, plans, and follow-ups current automatically, and it lists updating a firm's systems among the tasks Zocks performs for advisors. For firms thinking about a broad rollout, the same listing says Zocks comes with the controls and reporting needed to deploy it across the organization.